Before launch, the developer of a flashcard app wants to run one deck-generation test across several model families. The harness skips any model missing from a hand-kept allowlist, which so far holds only Opus and Sonnet names.

Each card comes back through structured outputs, the stable Claude API feature that shapes JSON by a schema, and three more families support it. The Haiku models are claude-haiku-5-5 and claude-haiku-4-5-20251001. Fable contributes claude-fable-5-2, claude-fable-5-1 and claude-fable-5. Mythos adds claude-mythos-5-2, claude-mythos-5-1, claude-mythos-5 and claude-mythos-preview.

```python
allowlist += [
    "claude-haiku-5-5", "claude-haiku-4-5-20251001",
    "claude-fable-5-2", "claude-fable-5-1", "claude-fable-5",
    "claude-mythos-5-2", "claude-mythos-5-1", "claude-mythos-5",
    "claude-mythos-preview",
]
```

When comparing results, keep in mind that some schema rules and limits differ on Claude 5.5 and earlier models.